**Q: I'm building a small report of spend limit changes, old amount versus new amount. Some update events have both numbers and some have neither. Why?**

The amounts are filled in only when the amount itself changed. In the Claude Compliance API feed (`GET /v1/compliance/activities`), `platform_spend_limit_updated` also covers snoozing an org-level limit and removing a snooze, and those events leave three fields unset:

- `previous_limit_usd`, the threshold before the change, in USD cents.
- `limit_usd`, the threshold after the change, in USD cents.
- `limit_action`, the action taken when the limit is reached: `notify_only` or `notify_and_pause`.

This example shows a limit raised from $1,000 to $2,500:

```json
{
  "type": "platform_spend_limit_updated",
  "previous_limit_usd": 100000,
  "limit_usd": 250000,
  "limit_action": "notify_and_pause"
}
```

Have your report skip events without amounts, and divide by 100 for dollars.